Claude Tag Bundle identifiers begin with the prefix `capp_`, as in `capp_011CZkZjLP1cWxj5EtMmdgbq`. When a caller wants the allowed and blocked hosts of one particular Bundle from the Claude API, this string goes into the URL path between `bundles/` and `/domains`. That slot in `/v1/organizations/claude_tag/bundles/{bundle_id}/domains` is the `bundle_id` path parameter of the beta List Bundle Domains endpoint.